`client.Beta.Files.List` and `client.Files.Download` work as a pair in the C# SDK to collect what an agent in a Claude Managed Agents session (beta) wrote to `/mnt/session/outputs/`. The first call, scoped to the session's ID, reports the files. The second fetches each one by its file ID. Listing can trail the session going idle by a few seconds, so a missing file calls for a retry.

```csharp
var files = await client.Beta.Files.List(new() { ScopeID = session.ID, Betas = ["managed-agents-2026-04-01"] });
await foreach (var file in files.Paginate())
{
    if (file.Downloadable != true) continue;
    using var download = await client.Files.Download(file.ID);
}
```